**Q: Do I really have to chase users to close Claude Desktop? I figured uninstalling the standard Windows package would shut the app down for me before I add the offline one.**

It won't. Removing the standard package of Claude Desktop on third-party (3P) leaves an open app running, and provisioning the offline package then fails. Ask every signed-in user to quit with **☰ > File > Exit** before you remove anything.

Then list the `claude` processes:

```powershell
Get-Process -Name claude -ErrorAction SilentlyContinue
```

Continue only when the command returns nothing. In the same-version replacement, backing up user data comes between quitting the app and removing the package, so run the command once more immediately before the removal and again require an empty result.